# Worked example: pointing a Claude telemetry destination at a new host

A team exports Claude API traces through a telemetry destination, the setting that holds an OTLP endpoint and the headers used to authenticate with it. Its collector is moving from `gateway.example.com` to `traces.example.net`, and an admin makes the change in the Claude Console.

She opens the OpenTelemetry settings page, confirms that the **Workspace** filter shows **All**, and clicks the destination. This page is where settings are edited and saved. It also has **Disable** or **Enable**, and its **More actions** menu has **Delete**. She needs none of those three today, though disabling or deleting would stop deliveries within about a minute.

In **OTLP endpoint URL** she enters `https://traces.example.net/otlp`. Because the host is different, the header values must be entered again, so she pastes in the `authorization` value. The token is about 900 bytes, well under the 4,096-byte limit for one header value. Her three headers also fit the other limits: 20 headers per destination, 128 bytes per name, and 16,384 bytes for all names and values combined.

This destination also has a **Traces endpoint URL**, which still names the old host. She has two valid choices: give it the same new host or clear it. She clears it and clicks **Save**.

After sending a Messages API request from a workspace that the destination covers, she watches the **Delivery** column, allowing up to a minute for it to catch up. **Healthy** confirms that the last delivery succeeded. **Failing** would mean that it did not, and hovering over the word would reveal the error. The column's other states are **No data**, for no attempt yet, and **Disabled**, for a destination that receives nothing.